Drafting a change to a bakery wholesaler's worker, a developer writes a tool list that holds only her new order lookup. A reviewer points out that the agent still relies on the standard tools and asks for both to be served.

With the Python SDK's `EnvironmentWorker` in a Claude Managed Agents (beta) self-hosted sandbox, the `tools` argument is a factory: a function that receives `env` and returns the list of tools. Since the worker answers only what is registered with it, the list needs the built-in toolset as well as the custom tool (a tool your own code runs):

```python
tools=lambda env: [*beta_agent_toolset_20260401(env), get_order_status]
```

The `*` unpacks the built-in tools, and `get_order_status`, her function decorated with `@beta_async_tool`, is appended. Import the toolset with:

```python
from anthropic.lib.tools.agent_toolset import beta_agent_toolset_20260401
```

The agent also needs a `custom` entry named `get_order_status`.